`ant beta:sessions:resources add` fills in its own `--type` value in v2 of the `ant` CLI, the command-line tool for the Claude API (v2 uses API version `2026-10-21`). On this beta command, `file` is the only value the flag can take, so the flag is optional and the CLI sends `file` for you. A command line that still includes `--type file` keeps working.